A plumber's son handles the family firm's online ads in the evenings. His headlines keep running too long for the platform, and he isn't sure which phrases customers really type when a pipe bursts. He wants fresh wording grounded in evidence from his own account.

PaidSync.ai's Google Ads and Meta Ads Skills plugin, listed in the Claude marketplace, includes `ad-copy-writer` for this. The listing says the skill both reviews existing ad copy and writes new copy that fits each platform's limits, which addresses his length problem. It builds that copy from two things: what already wins in the account and what people actually search. The formats it handles include responsive search ads on Google and Microsoft, as well as Meta ads. He can give it his exports, or let it work live through the bundled PaidSync connector.